**Red text in the console that isn't the problem**

While chasing a blank frame, Yuki opens the browser's developer console on the Claude page. Her MCP App is supposed to load her travel agency's itinerary website in an `<iframe>`, and the first error she sees is this:

```
Unrecognized Content-Security-Policy directive 'webrtc'.
```

She starts searching her website's headers and her MCP server's code for the word, and finds nothing.

Errors such as this one come from Claude's own frames, so Yuki can ignore them when she debugs a website embedded in an MCP App. The messages that explain a missing site are different: a Content Security Policy error that names `frame-src` or `frame-ancestors`, an error that names `X-Frame-Options`, or a line that begins with `[mcp-ext-apps-host]` and names `frameDomains`. She scans the console again for those and matches what she finds to its cause.